**Sequence of a Patent Run in `/claim-chart`**

The `/claim-chart` skill in the litigation-legal plugin of Anthropic's anthropics/claude-for-legal repository gives Claude an order of work for patent claim charts. An infringement run might be invoked this way:

```
/claim-chart --patent --infringement --claim 1
```

**At the start.** `--patent` mode requires a patent number and at least one asserted claim. The other sub-modes are `--invalidity` and `--review`.

**Before handling litigation documents.** Claude asks whether any came through disclosure or discovery. For England & Wales, the skill explains that CPR 31.22 subjects disclosed documents to the implied undertaking, which confines their use to the proceedings in which they were disclosed. The exceptions are court permission, consent of the disclosing party, or the document having been read in open court. The skill states that using them without permission for a different matter, a different claim, or a commercial purpose is a contempt.

**Parsing.** The asserted claims are broken into elements, disputed terms are flagged for construction, and any Markman order (the court's construction of claim terms) is applied.

**Mapping.** Cells are filled and pin-cited. A value whose first character is `=`, `+`, `-`, `@`, a tab, or a carriage return receives apostrophe-prefix neutralization before it is written.

**Writing.** The chart goes out as markdown, as CSV values with a `_sources` companion, and as Excel or Sheets depending on the user's preference. Every output bears the work-product header.

**Closing readout.** Claude reports claim(s), target(s), jurisdiction, phase, element counts by state, the gap list, and file paths, and repeats the reminder that every cell is a lead.